# Sorting Exercise: Must It Change, or Can It Wait?

Each item below is existing code that met the Claude Platform releases of August 19 and 20, 2026. Decide whether it needed an edit, then read the answer.

**A. A Python service passes `top_k` to a Messages method and upgrades to Python SDK v1.0.**
Must change. Version 1.0 (August 20) removed `temperature`, `top_p`, and `top_k` from Messages methods, along with the legacy Text Completions API and the tool runner's client-side `compaction_control`.

**B. A curl script sends `anthropic-beta: ce-user-management-2026-07-13` when editing Claude Enterprise groups through the Admin API.**
Can wait. User management for members, invites, groups, and custom roles left beta on August 19. The header became unnecessary on group and custom-role requests but was still accepted unchanged.

**C. A Python v1.0 worker creates `AnthropicBedrock` with no AWS region configured.**
Must change. The client raised an error where it once defaulted to `us-east-1`.

**D. A Claude Managed Agents definition lists `agent_toolset_20260401` `configs` entries with only `name`, `enabled`, and `permission_policy`.**
Can wait. Such requests kept working. An edit was needed only to adopt additions such as `allowed_domains` or `blocked_domains` on `web_search` or `web_fetch`; `type` was optional.

**E. Async Python code on v1.0 parses a `.with_raw_response` result without awaiting.**
Must change, to `await response.parse()`.

**F. A backend sends `files-api-2025-04-14` to `/v1/files` and `skills-2025-10-02` to `/v1/skills`.**
Can wait, with a caveat. Both APIs left beta on the Claude API on August 19, and Messages requests referencing files or loading Skills via `container` no longer needed the headers either. Skills requests with the header behaved unchanged, while `/v1/files` requests with theirs received the previous response format.